An e-bike maker's communications team gets press release drafts from a Claude API tool. One draft boasted a battery range that appeared in none of the spec sheets, and now staff compare every sentence by hand.

A draft-then-verify prompt moves the first check into the same request. Claude writes using only the supplied documents, then looks for a direct quote behind each claim. Any claim without one is removed, and empty [] brackets mark the spot:

```text
Draft a press release for our new e-bike using only information from these spec sheets.
<documents>
{{DOCUMENTS}}
</documents>

After drafting, review each claim. For each claim, find a direct quote from the documents that supports it. If you can't find one, remove that claim and mark where it was removed with empty [] brackets.
```

The brackets show staff where something was cut. Hallucinations drop but can still occur, so critical figures get validated before publication.